**My session runs several agents. Does each one get its own allowance of 500 skills?**

No, the allowance belongs to the session. In Claude Managed Agents (beta), a session can have at most 500 skills, counted once across all of the session's agents. Skills are the reusable, filesystem-based resources that give an agent domain expertise.

Adding agents to a session doesn't multiply the limit: a session with three agents still has a ceiling of 500 skills, not 1,500. It's easy to assume otherwise because the `skills` array is set on each agent definition, but the maximum is measured at the session level. When you plan a multi-agent session, check the session-wide count against 500.